Bigdata.com, available through the Claude marketplace, lets users pull company, ETF, country and market tearsheets. A tearsheet is a short summary of key information on one subject, and an ETF is an exchange-traded fund. With Bigdata.com in Claude, users can also check the earnings calendar and screen names by sector or metric.